**Wait, replace, tag or unblock: fixing a failed CMEK check on Azure**

A check that fails just after you assign a role may only need time, since new role assignments can take a few minutes to apply. An AES key under 256 bits, or any unsupported key type, calls for a newly created key of a supported type. A tag problem is solved by putting the correct organization tag on the current key version, and a network block by comparing vault rules with the settings Anthropic requires. These are the fixes when Anthropic's verification of a customer-managed encryption key (CMEK) fails on Azure Key Vault.